# Decision guide: code that meets something newer than the Anthropic Ruby SDK

Responses from the Claude API can contain enum values, block types and fields that a given version of the `anthropic` gem doesn't model. The guidance below comes from CLAUDE.md in anthropics/anthropic-sdk-ruby.

**What form will the unknown value take?** The SDK's converters never raise on it.

- For an enum member, you get the raw String.
- For a `type` inside a union of models, you get a best-effort instance of the nearest known variant class. Its `#type` is that raw String, and `#to_h` reaches the unknown fields.
- For a value that matches nothing at all, you get a Hash.

**Is matching on the class enough?** Not when the exact kind matters, because unknown data can land in a known class. Check `type` or the generated constants.

**Should a fallback arm raise?** Only if the stream is genuinely malformed. Otherwise keep it a no-op: handle what you recognize and pass the rest along. The stakes are highest in `MessageStream`, the tool runner and middleware, where an exception tears down the response the caller is receiving.

**Can a streamed block be assumed to grow by appends, as text does?** No. Certain blocks arrive whole at `content_block_start`, and others, such as compaction, are sent as a placeholder plus one delta.

**Should behavior branch on a model ID?** Prefer an explicit option, or just send the request. A list of model names is out of date at the next launch and seldom includes the Bedrock/Vertex spellings. The accepted precedents are `Client::MODEL_NONSTREAMING_TOKENS` and `Resources::Messages::MODELS_TO_WARN_WITH_THINKING_ENABLED`, exact-match tables mirrored from the other SDKs.